Writing interfaces before any implementation is the house rule on Ingrid's Go team. She is wrapping the calls that create, fetch, change, file away and enumerate containers of agent notes, and she needs the exact return types for her mocks.

These calls belong to `client.Beta.MemoryStores`, the beta service for memory stores in the Anthropic Go SDK. Four methods share a result: `New`, `Get`, `Update` and `Archive` all return `*anthropic.BetaManagedAgentsMemoryStore`. `List` returns a page, `*pagination.PageCursor[anthropic.BetaManagedAgentsMemoryStore]`.

```go
// newParams is an anthropic.BetaMemoryStoreNewParams
store, err := client.Beta.MemoryStores.New(ctx, newParams)

// listParams is an anthropic.BetaMemoryStoreListParams
page, err := client.Beta.MemoryStores.List(ctx, listParams)
```

Neither of those two calls takes an ID string, whereas `Get`, `Update` and `Archive` take a `memoryStoreID` after the context. Every method also returns an `error`, which Ingrid's interface has to include.